**Q: Does `claude --resume` with `--bg` keep the session's ID or fork it? I remember it always making a copy.**

It always made a copy before Claude Code v2.1.257, under a new ID and with no message. That release changed the form that passes a session ID:

```bash
claude --resume <session-id> --bg
```

From v2.1.257, this command continued the session in the background under its own ID, or started a copy under a new ID and printed a `note:` line explaining why.

The other forms still copy. `--continue`, a bare `--resume`, and `--resume` with a name or path start a copy and print the same note. To continue under the original ID, pass the session ID and check the output for a `note:` line. Background sessions appear in agent view (`claude agents`), a research preview.